**Temp directory `is not a directory` in Claude Code**

Claude Code on macOS and Linux prints this refusal when the entry at its private temp path isn't a directory, since it may be a symlink planted by an attacker:

```text
Temp directory /tmp/claude-501 is not a directory (may be an attacker-planted symlink). Refusing to use it. Set CLAUDE_CODE_TMPDIR to a directory you control, or ask an administrator to remove it.
```

Remove the symlink that the error names, taking care not to remove its target, and start Claude Code again.